How does a customer's employee end up on Claude's approval page at `auth.claude.com`? The product's back end redirects their browser there after they click a button in the product. On that page they sign in and, if their role in the customer's Claude organization is Admin or Billing, approve the product's OAuth app. The button is "Link your Claude organization", and clicking it is the first step of the Linked billing flow in Claude Platform OAuth (beta).